The adoption chart that a developer maintains for a hotel group suddenly looks wrong: usage counts for Claude add-ons seem low, and the group's own add-ons appear without their names. She suspects her parsing code and checks the web dashboard, which shows the same thing.

Her code is fine. Under customer-managed encryption keys (CMEK) on Claude Enterprise, where the organization's key encrypts its data, admin analytics for skills and connectors leave out usage in chat, including chat in the unified Claude experience (chat and Cowork combined). They hide custom connector names and replace custom skill and custom plugin names with a placeholder. This applies in both the claude.ai analytics dashboard and the Claude Enterprise Analytics API.

Other reports won't fill the gap: Claude smart reports and Claude Code contribution metrics from GitHub (beta) are off regardless of organization settings.